**The Compliance API as a precondition for Claude Tag history**

The Compliance API must be on at the moment a Claude Tag change happens for the Activity Feed to record it. Anything changed before it was first turned on, or during a period when it is off, goes unrecorded. With it on, an edit in claude.ai and an edit through the Claude Tag API (beta, Claude Enterprise organizations only) record the same events, so a single feed query returns both. A few changes are exceptions to that match, and replacing a secret is one of them.